The deployment script for a pharmacy-chain staff handbook bot takes a platform name and must output the right string for Claude Sonnet 4.6. Its author was about to maintain six separate entries by hand, one per platform.

Two strings cover all six:

| Where the request goes | Model ID |
| :-- | :-- |
| Claude API, Microsoft Foundry, Claude Platform on AWS, Claude Models on Google Cloud (Google managed), Claude Models on Google Cloud (Anthropic managed) | `claude-sonnet-4-6` |
| Amazon Bedrock (`bedrock-runtime` endpoint) | `global.anthropic.claude-sonnet-4-6` |

A rule such as "if AWS, use the long string" would be wrong, because Claude Platform on AWS takes the short ID. Only Amazon Bedrock uses the Bedrock-style ID, and there Claude Sonnet 4.6 is reached through the InvokeModel and Converse APIs on `bedrock-runtime`.